**Which GKE versions work with `cma-sandboxes`? And once I freeze upgrades, am I done?**

The Helm chart for Claude Managed Agents (beta) needs Google Kubernetes Engine (GKE) 1.35, or a 1.36 version that is 1.36.3-gke.1767000 or later. You also need a maintenance exclusion that blocks minor version upgrades, since an automatic move to the next minor version can make sandboxes fail.

You aren't done after that. The exclusion can last no longer than the end of support for your cluster's minor version. Note that date and upgrade the cluster yourself before the exclusion ends, following "Upgrading a GKE cluster" in the chart's install guide on GitHub.